The ERP at a gear plant lists three plating shops, and a sourcing analyst assumes any of them can take the work. Meanwhile, one supplier the plant approved doesn't appear in the ERP at all.

Claude for Manufacturing's `supplier-quote-request` skill has a label for each mismatch on its step 8 candidate list. A vendor found in the ERP vendor records but absent from the `### Approved suppliers` table in `## Plant context` is listed as *not confirmed approved*. The reason is that the ERP holds vendors, not which ones are approved for what.

The opposite case gets its own wording. An approved ID that isn't in the vendor records is listed as *approved in Plant context, not found in vendor records*. A name or contact may be missing, and the buyer needs to know that before drafting an email to that supplier.